**Appealing a Claude suspension: where is the form?**

*My Claude account got terminated and I'm sure it's a mistake. I assumed a banned login wouldn't work anymore, so I've been hunting for an appeal page while signed out. Where is it?*

You won't reach it while signed out, because the appeal form is accessible only when you're logged in. Go to claude.ai, sign in with the same account that was banned, and fill out the appeal form. This is the route for anyone who feels their Claude account was wrongly suspended or terminated. Once you submit the form, Anthropic's Safeguards team can look further into why your account was disabled.